**What is MeetGeek in the Claude marketplace?**

MeetGeek appears in the Claude marketplace as an MCP server for MeetGeek API integration. The listing describes it as providing tools to manage four kinds of things: meetings, transcripts, highlights and insights. Its full name is the MeetGeek MCP Server, and it connects to MeetGeek.ai, an AI-powered meeting assistant. The marketplace entry is therefore the integration layer over the MeetGeek API, while MeetGeek.ai is the product that records, transcribes and analyzes the meetings whose data the tools work with.